An organization running Claude Code may want to know its return per developer, whether tenure relates to effective use, whether subscriptions would be better than pay-as-you-go billing, where developers get stuck, and whether bug fixes are resolved faster (MTTR). Sample pseudocode for each of these five questions, built on Claude Code's telemetry metrics, appears in Kashyap Coimbatore Murali's guide "A quickstart to measuring the return on your Claude Code investment". Anthropic publishes that guide in the GitHub repository anthropics/claude-code-monitoring-guide, and it presents the examples as demonstrations of insights an organization can extract from its own data.